Months of tuning went into a podcast show-notes generator on Claude Sonnet 5, and the developer settled on one setting for how hard the model works. Now the product is moving to Claude Sonnet 5.5, and copying the old value looks like the easy path.

The setting is effort (`output_config.effort`), and the old value shouldn't be carried over. Claude Sonnet 5.5 supports all five effort levels: `low`, `medium`, `high`, `xhigh` and `max`. On the Claude API its default is `high`. Its levels are calibrated differently from those of Claude Sonnet 5, so a level with the same name doesn't produce the same amount of thinking on the two models.

The right step is a fresh effort sweep: run the product's evals on `claude-sonnet-5-5` at several levels, compare the show notes, and choose the level from those results.